**I want to track when the CA certificates on our Claude API tunnels were added and when they run out. Does the API give me those dates, and can I assume both are always set?**

It gives you both, but only one is always a string. In the `BetaTunnelCertificate` object of the Tunnels API, `created_at` is an RFC 3339 datetime string for the moment the certificate was registered. The `expires_at` field is an RFC 3339 datetime string for when the certificate expires, or `null` if it does not expire, so handle the null case before parsing. Remember that the Tunnels API is in research preview: it requires the `anthropic-beta: mcp-tunnels-2026-06-22` header and may change without a deprecation period.